**Reviewing a teammate's Python for timing grader rounds in Claude Managed Agents. It does `starts[event["outcome_evaluation_start_id"]]` on every end event. Safe?**

Not in every case. On `span.outcome_evaluation_end` in Claude Managed Agents (beta), `outcome_evaluation_start_id` normally holds the ID of the event that began the grading round. But a `user.interrupt` that arrives while an outcome is active yields an end event with `result: "interrupted"` even if evaluation hadn't started. The field is then an empty string and not an event ID, so the direct lookup has nothing to match. Ask for a check first:

```python
start_id = event["outcome_evaluation_start_id"]
if start_id:
    start_event = starts[start_id]
else:
    start_event = None  # interrupted before evaluation started
```

Here `starts` is the teammate's dict of `span.outcome_evaluation_start` events, and `event` is the end event as a dict.